**If my workflow runs `ant apply` on every push to `main` and then pushes the lockfile to `main`, won't it loop forever? What should the commit step look like?**

Exclude the lockfile from the trigger. With `paths-ignore`, the commit of `claude-lock.json` (where `ant apply --yes .` records your Claude API resources) doesn't start the GitHub Actions workflow again:

```yaml
on:
  push:
    branches: [main]
    paths-ignore: [claude-lock.json]
```

After configuring a Git user, the commit step runs:

```bash
git diff --quiet claude-lock.json && exit 0
git commit -am "Update claude-lock.json [skip ci]"
git pull --rebase
git push
```

The first line ends the step early when the lockfile is unchanged. The rebase is there because `main` can move while the apply is running, and a plain push would then be rejected.